To keep certificates lean, an engineer at a vineyard cooperative stripped every field that looked optional from the team's templates. Among the casualties were the identifiers that tie a certificate to its signer. Now the same templates are about to be used for Claude's connection to the harvest-logging tools.

Those fields have to come back for an MCP tunnel in Claude Enterprise. The certificate authority (CA) must carry a `SubjectKeyIdentifier`. A server certificate that the cooperative issues must carry an `AuthorityKeyIdentifier`, and its value must match the CA's `SubjectKeyIdentifier`. The engineer restores the first extension in the root template and the second in the server template, issues both certificates again, and compares the two values side by side. The `AuthorityKeyIdentifier` rule, like the other server certificate requirements, applies only when the cooperative issues the server certificate.